Which activities, from when, and in what order? A Compliance API Activity Feed request answers each question with a URL-encoded query parameter. Limiting the results to Security posture activities takes `activity_types[]=org_security_control_attestation_updated`. The earliest creation time to read goes in `created_at.gte`, for example `2026-10-20T00:00:00Z`. Oldest-first results come from `order=asc`. The example request to `https://api.anthropic.com/v1/compliance/activities` also adds `limit=5000` and two headers, `x-api-key: $ANTHROPIC_COMPLIANCE_ACCESS_KEY` (the Compliance Access Key) and `anthropic-version: 2026-10-21`.